An agent job that Rafael built on his own machine is moving to production. The agent can work for several minutes, and the request handler that starts it can't stay connected for that long.

During development he watched the Claude Managed Agents session (one agent run) by streaming its events, which needs a long-lived server-sent events connection and a process that stays alive for the whole turn. When the agent might run for minutes and the handler can't hold a connection open, there are two alternatives.

The first is polling. In the Python SDK he calls `client.beta.sessions.events.list(session.id)` in a loop and stops when the last event is `session.status_terminated`, or `session.status_idle` with `stop_reason.type == "end_turn"`.

The second is the `session.status_idled` webhook, the production counterpart of polling. The two names differ: the webhook is `session.status_idled`, while the session event is `session.status_idle`.